A logistics startup's lead engineer has a working demo of an agent that reconciles shipping records. Her board wants it live soon, and she estimates months of work to build everything around it: hosting, a tuned loop, and the rest of the plumbing.

Claude Managed Agents is Anthropic's offering for this gap. It is a suite of composable APIs for building and deploying production-grade agents, and it pairs two things she would otherwise assemble herself. One is an agent harness, the machinery that calls Claude and runs the agent's loop, which is tuned for performance. The other is production infrastructure. Anthropic says this pairing allows teams to go from prototype to launch "in days rather than months." That timeline is Anthropic's claim about the product.